**Sonnet 5.6 rejects both my attempts to suppress thinking**

*I wanted plain answers from Claude Sonnet 5.6. First I sent `thinking: { type: "disabled" }` and got a 400. Then I tried a small thinking budget, and that was a 400 too. Would low effort make `disabled` go through?*

No. Thinking is always on for Claude Sonnet 5.6, Claude Opus 5.6 and Claude Opus 5.5. On these models the Claude API returns a 400 for `{ type: "disabled" }` at every effort level, and it returns a 400 for a thinking budget as well.

The valid choices are to omit `thinking` or to send `{ type: "adaptive" }`, which is equivalent. Depth is set through `output_config.effort`, as in this TypeScript call:

```typescript
const response = await client.messages.create({
  model: MODEL_ID, // Sonnet 5.6, Opus 5.6 or Opus 5.5
  max_tokens: 16000,
  output_config: { effort: "low" },
  messages: [{ role: "user", content: "What is 27 * 453?" }],
});
```